# Timeline: Moving a Telemetry Destination to a New Collector Host

This illustrative sequence follows an `anthropic_telemetry_destination`, the Anthropic Terraform provider's resource for exporting spans to an OTLP/HTTP endpoint, through a change of host. The URLs and header value are placeholders.

**Start.** The destination sends an `authorization` header from the write-only `headers_wo` map.

```terraform
endpoint_url       = "https://gateway.example.com"
headers_wo         = { authorization = "<collector credential>" }
headers_wo_version = 1
```

**Edit.** An engineer sets `endpoint_url` to `https://collector.example.com/otlp`. The `/otlp` prefix is allowed. The per-signal path `/v1/traces` stays out, because the API appends it on delivery. If the new collector took traces on another path, `traces.endpoint_url` would need to be set too.

**First apply.** The host changed while `headers_wo_version` stayed at 1. The API removes all headers from the destination, and `header_names` reads back empty. A change of scheme or port has the same effect.

**Later applies.** The provider does not resend the headers while the version number is unchanged.

**Repair.** The engineer sets `headers_wo_version = 2`, although any other number would do. The provider sends every configured header in place and removes any others. The number itself never goes to the API. Adding, changing or removing a header always needs this version change.

**How to avoid the gap.** Changing `headers_wo_version` in the same apply as the URL keeps the headers, and so does replacing the resource with `terraform apply -replace`. Replacement carries a risk on Claude Platform on AWS, where Terraform sees only the workspaces of your account and Region. Replacing the destination, like switching between `all`, `include` and `exclude`, can remove the other workspaces from its list without the plan showing it.